**Timeline: The Claude Partner Network Reseller Program in Japan and Korea**

This timeline orders the time references in Anthropic's announcement of its reseller program for the Claude Partner Network. Resellers are partners that sell Claude to their customers and hold the commercial relationship.

**Since 2023.** Nomura Research Institute (NRI), one of the program's launch partners in Japan, dates its regard for Claude's safety and performance to this year. NRI said it has halved document review time, boosted development productivity by adopting Claude Code company-wide, and supported many clients.

**Since October 2025.** Anthropic used this month as the baseline for its growth figure. At the time of the announcement, it said that the number of enterprises using Claude in Japan alone had increased tenfold since October 2025. The figure was given for Japan and not for Korea, although Anthropic credited partners in both countries with delivering some of the most sophisticated Claude deployments.

**At the announcement.** Anthropic introduced the reseller program and launched it in two countries, Japan and Korea. Nine initial partners took part, five of them in Japan and four in Korea.

**After the announcement.** Anthropic stated its next step in one sentence: "In the coming months, we'll add more partners and countries to the reseller program." That statement was a plan as of the announcement.